OneNote support in the built-in Microsoft 365 connector of Claude Desktop on third-party (3P), announced on Dec 10, 2026, has to be turned on by an admin. The admin adds OneNote's new permissions to the connector's scope setting, which controls what users can use. This step comes only after every computer in the organization has version 19.9903.0 of the Claude desktop app. The 3P version sends model inference through a provider the organization configures.